**Q: Which Claude models are supported for the find-refusals-in-a-batch-and-resubmit approach?**

Twelve models are listed as supported for the pattern of finding refused requests in a Message Batch's results (type `succeeded`, stop reason `refusal`) and sending them to another model in a second batch:

- **Fable:** `claude-fable-5-2`, `claude-fable-5-1` and `claude-fable-5`
- **Mythos:** `claude-mythos-5-2`, `claude-mythos-5-1` and `claude-mythos-5`
- **Opus:** `claude-opus-5-6`, `claude-opus-5-5` and `claude-opus-5`
- **Sonnet:** `claude-sonnet-5-6` and `claude-sonnet-5-5`
- **Haiku:** `claude-haiku-5-5`

Batches have no server-side fallback, so your own code collects the refused requests and resubmits them.